**Serializers and stream parsers with preserved thinking**

A serializer can alter Claude's assistant turns by dropping block types it doesn't recognize, or by reordering, merging, or splitting blocks. Any of these changes what came before every later block, which can invalidate thinking on Claude API models with preserved thinking, such as Claude Opus 5.6. A stream parser you wrote yourself can cause trouble too, by discarding a thinking block that received no text. The stream helpers in the Claude SDK keep that block.